**Decision guide: choosing `workspaces` for `anthropic_beta_telemetry_destination`**

The `anthropic_beta_telemetry_destination` resource in the Anthropic Terraform provider (public beta) defines an OpenTelemetry destination for an organization's spans. Its `workspaces` argument says which workspaces the destination covers, and three questions settle its value.

*Which workspaces should export?* Choose `all` to cover every workspace that exists now and every one created later. Choose `exclude` for the same reach minus a list of workspaces to skip. The third option is `include`. On Claude Platform on AWS, `all` and `exclude` apply to every Region. A configuration can list no more than 100 workspaces, so a destination that has to cover more uses `all`, or `exclude` with the workspaces to leave out:

```terraform
workspaces = { exclude = { workspace_ids = ["wrkspc_..."] } }
```

*Who edits the list?* A workspace that is added to or removed from the list outside Terraform appears in the plan, and the apply undoes that change. Undoing it can start or stop that workspace's export. If the list is managed outside Terraform, put this in the resource:

```terraform
lifecycle { ignore_changes = [workspaces] }
```

*Does the destination run on Claude Platform on AWS?* There, Terraform sees only the workspaces that belong to your account and Region. Two kinds of apply can remove the other workspaces from the list: one that replaces the destination, and one that switches between `all`, `include` and `exclude`. The plan does not show those removals, so reading it will not reveal that such a switch or replacement drops workspaces from other accounts or Regions.